Makers who want a working example of hardware that talks to Claude Cowork and Claude Code over BLE (Bluetooth Low Energy) can study Anthropic's desk pet firmware for ESP32. It demonstrates a single device implementing the protocol laid out in `REFERENCE.md`, and its contributing guide says of it, "It's not an actively maintained project." The code is published on GitHub as anthropics/claude-desktop-buddy, where CONTRIBUTING.md labels it a reference implementation.